**I've heard that any edit to `tools` invalidates preserved thinking on the Claude API. Does that include deferred tools Claude has never touched?**

There's an exception for those. On models with preserved thinking, such as Claude Opus 5.6, the prefix check compares `system`, `tools`, and earlier messages against what came before each thinking block when Claude produced it, and an ordinary tool edit does fail it. A tool marked `defer_loading: true` that nothing has referred to doesn't count as a change, though. The reason is that a deferred tool stays out of Claude's context until something refers to it. The exception has two conditions, and both must hold: the tool is deferred, and nothing has referred to it yet.